Data that Anthropic couldn't deliver to your storage has a lifespan of about 1 day, counted from when it was sent; anything still unrecovered at that point gets deleted. This situation arises when the bucket connected to an Enterprise Frontier Safeguards (EFS, beta) workspace on Claude Platform on AWS stops working, since Anthropic's writes can't go through during the failure. The right response to a failing EFS bucket is to alert your Anthropic account team as soon as you notice it.